**Linking a second attempt to the refusal that caused it**

A podcast studio's script-writing tool calls claude-opus-5-6 through the Claude API. When a request is refused, a home-made handler resends it to a different model as an unrelated call, and nothing ties the two together.

Fallback credit redemption, a beta feature of Claude Platform, provides that link. With the beta header `fallback-credit-2026-07-01`, a refused request can return a credit token in `stop_details.fallback_credit_token`. The tool passes the token in the `fallback_credit_token` field of its retry to a permitted fallback model, and the retry redeems it. The retry's response reports the outcome of the redemption in the `usage.fallback_credit` object.

The handler should send a fallback beta on both calls and check the token first, because some refusals return `null` there. Requests that are part of a batch, for example, never get a token.